**Code review: a pull request that moves attributed traffic to Amazon Bedrock**

*Change under review:* a Python service that calls Claude is being pointed at Claude in Amazon Bedrock (`bedrock-mantle`). Each request should carry a user profile ID, which attributes it to one end customer. The author kept the SDK client for the Claude API and noted, "Tested it, no errors."

**Comment 1 (blocking): wrong client.** A clean test run proves nothing here. The Claude API client sends the ID in the `anthropic-user-profile-id` header, and Amazon Bedrock does not read that header. A request with the ID only in the header goes unattributed, and you can't count on an error to reveal it. Bedrock expects a top-level `user_profile_id` field in the request body. The latest SDK client for `bedrock-mantle` writes it there:

```python
from anthropic import AnthropicBedrockMantle

client = AnthropicBedrockMantle(aws_region="us-east-1")

message = client.messages.create(
    model="anthropic.claude-opus-5-5",
    max_tokens=1024,
    messages=[{"role": "user", "content": "Hello, Claude"}],
    user_profile_id="uprof_011CZkZCu8hGbp5mYRQgUmz9",
)

print(message)
```

**Comment 2 (blocking): credentials are mixed up.** The change reuses the credentials of our Claude API organization for inference. With Amazon Bedrock, user profiles are created in an Anthropic organization on another platform, usually the Claude API, and that organization's credentials serve only to manage the profiles. The requests to Claude must keep using our Bedrock credentials. Microsoft Foundry and Claude Models on Google Cloud (Google managed) split the two roles the same way.

**Comment 3: one model needs a branch.** The service can also route to Claude Opus 4.1, which is the only model on Amazon Bedrock that does not accept a user profile ID. A Claude Opus 4.1 request that includes the ID can fail with a `400`, so drop the field on that path.